Turning a finished prompt into something deployable takes one click in Anthropic's developer tooling. After the prompt is finalized, the user receives what Anthropic calls "a production-ready API call you can immediately deploy." The control that produces this call is labeled "Get Code," and it is found in the Anthropic Console.